Accepting terms on behalf of a whole organization can happen through any of three actions: installing, enabling, or using a particular Thomson Reuters connector in Claude. Anyone unwilling to accept is told not to use it. What governs use is the "Agreement," meaning the organization's agreement with Thomson Reuters for CoCounsel Legal, together with the "Usage Terms" printed on the Claude marketplace listing page. These rules belong to the CoCounsel Legal connector.